**Archived user profiles and Linked billing**

An archived user profile is the exception to what Linked billing, a Claude API beta, can link. User profiles are records in the developer's organization that each stand for a customer. One that has been archived can't be linked to a customer's Claude organization. Every other existing profile is eligible, and linking leaves both its ID and its usage history as they were.